**Our network uses tenant restrictions. Can I replace all the child org IDs with just the parent's ID?**

No, keep both. The parent organization's ID doesn't cover its child organizations. Under centralized management (beta on Enterprise plans), tenant restrictions already apply to the parent console at admin.claude.com, so your list of allowed organization IDs, the `anthropic-allowed-org-ids` header, needs the parent ID along with every child organization ID you want to allow.

The parent ID is shown on the console's General page, and the Organizations page lists each child's ID. If the parent ID is missing from the list, parent owners and admins on that network can't manage the parent console.